Order matters when a Claude Enterprise MCP tunnel moves between two certificate authorities (CAs) that you supply with their keys. Note the outgoing CA's fingerprint first, so that the final revocation hits the right one. Have an Owner add the incoming CA to the tunnel before setup issues a server certificate from it. Once that certificate is verified and the proxy has restarted or reloaded, the key file leaves its creation directory for your secrets manager, in the step named **Secure the new CA key**.